**`claude --continue` and `claude --resume`**

`claude --continue` and `claude --resume` were added in Claude Code 0.2.93 on April 30, 2025, to resume conversations from where the user left off:

```bash
claude --continue
claude --resume
```

The same version gave Claude a Todo list to help it stay on track and be more organized. Version 0.2.100 (May 2, 2025) made db storage optional, with the caveat that missing db support disabled `--continue` and `--resume`.